**Fix with Claude Code** appears with risk detection findings in self-hosted Claude Managed Agents, where a finding is one risky act in a session. Its **Open in** control sends a prompt for the fix to Claude Code in the terminal or to Claude Desktop. The prompt asks Claude Code to confirm the finding, propose the smallest change, and wait for your approval. Fixes that change a memory or pause an agent have no prompt.